The `/legal-clinic:client-intake` skill in Anthropic's claude-for-legal legal-clinic plugin assigns each new matter one of four triage classifications at Step 5. Urgent means a deadline in days, a safety issue, or imminent irreversible harm. Time-sensitive means a deadline in weeks, with harm ongoing but not immediately irreversible. Standard means there is no immediate deadline and the matter can queue normally. May be out of scope means the issue is outside the clinic's practice areas and is flagged for referral assessment. The label is an input to triage and does not decide whether the case is accepted.